**Q: Is it true that Classmethod's rulesync was written almost entirely with Claude Code?**

That is what Anthropic's customer story reports. "rulesync" is an open-source project that Classmethod, a Japanese cloud integrator, developed for its development workflows. According to the story, 99% of the rulesync codebase was implemented using Claude Code, the command-line agentic coding tool Classmethod had chosen after evaluating several alternatives. The 99% share belongs to this one project. It should be quoted as a figure about rulesync and not as the proportion of all Classmethod code produced with Claude Code.